An app on Claude Opus 4.8 that rewrites old messages never hears a complaint about it, and the same holds on Claude Sonnet 5 and Claude Opus 5, 4.7, 4.6, 4.5, and 4.1. None of them verifies the content ahead of returned thinking blocks. Claude Sonnet 5.5 and Claude Opus 5.5 might also let such a request through. Claude Opus 5.6 performs that verification, called the prefix check, and by default rejects a failing Messages API request with a "bound to a different conversation" 400 error.